A user who sends three angles of a product expects all three to shape the result, and the QuickDesign skill lists a single-image edit in that situation among its common mistakes. To catch this, Claude is told to re-scan the user's messages and establish which reference photos were actually uploaded before generating any image or video. That check is step one of the pre-generation checklist at the end of the QuickDesign skill's multi-reference pattern guide, a file in the anthropics/claude-plugins-community GitHub repository.